A developer who holds the ID of an organization invite and wants to see that invite's details can look it up through the Claude API. The lookup works on one invite at a time, selected by ID, and the result comes back as an `OrganizationInvite` object. The endpoint that does this is named Get Invite, reached at `GET /v1/organizations/invites/{invite_id}`.